**What's the absolute lowest thinking setting Claude Sonnet 5.5 accepts? I want it answering without a reasoning phase first.**

The floor is the `between_tools` type, which turns off up-front thinking:

```
thinking: {type: "between_tools"}
```

One condition applies: send it at `high` effort or below. Effort is the parameter that steers how much the model thinks, and `high` is already the Claude API default for Claude Sonnet 5.5, so the default level qualifies.

If you send no thinking setting, Claude Sonnet 5.5 uses adaptive thinking, choosing for itself how much to think as steered by effort. The `"disabled"` type looks like the obvious lower option, but Claude Sonnet 5.5 answers it with a 400 error.